A recipe app switches Claude models, and its requests begin failing with a 400 error. The request sets `tool_choice` as follows so that each response contains precisely one tool call:

```json
{"type": "any", "disable_parallel_tool_use": true}
```

One cause to check is whether the new model supports forced tool use. On the Claude API, models without it return a 400 error when the `tool_choice` type is `any` or `tool`.

For such a model, the alternative is to allow at most one tool call by changing the type to `auto`:

```json
{"type": "auto", "disable_parallel_tool_use": true}
```

The `disable_parallel_tool_use` flag still prevents multiple calls in one response. The guarantee is weaker, though, because Claude may answer in text without calling a tool, so the app needs to handle that outcome.